An appliance warranty provider wants fewer chats reaching its staff, so the developer of its Claude API chatbot considers making handoffs to a person rare. A support supervisor objects that disputed claims need a human. Each concern has its own metric for a Claude support chatbot, and tracking both shows the trade.

Deflection rate, a business impact metric, is the percentage of inquiries the chatbot handles successfully without human intervention. The typical aim is 70–80 percent, depending on how complex the inquiries are. The word "successfully" matters: the rate counts handled inquiries.

Escalation efficiency, a task metric, measures Claude's ability to recognize when a query needs a human and escalate appropriately. Track correctly escalated conversations against those that should have been escalated but weren't, and aim for 95 percent or higher. A disputed claim the chatbot kept to itself would show up here as a missed escalation.